The prefix `slws_` marks a workspace's identifier in the Claude Tag Slack channel schema of the Anthropic Terraform provider (public beta). Among the reply mode attributes of the `anthropic_beta_claude_tag_slack_channel` resource, such an identifier is a string that a configuration can read but not set. The field is named `slack_workspace_id`, and the nested attribute that exposes it is `sources.reply_mode.slack_workspace`.